The async counterpart of `@beta_tool` in the Anthropic Python SDK is `@beta_async_tool`. It defines tools for the tool runner, the beta helper that executes tools when Claude calls them, in programs built on the async client. A function under this decorator is written with `async def`.

```python
@beta_async_tool
async def calculate_sum(a: int, b: int) -> str:
    """Add two numbers together.

    Args:
        a: First number
        b: Second number
    """
    return str(a + b)
```